Spare-parts catalogues for farm machinery run very long, and one vendor's tool drafts them with whichever Claude model a customer picks from a dropdown. The developer wants an "extra-long catalogue" checkbox, enabled only for models that can deliver it.

The checkbox maps to the `output-300k-2026-03-24` beta header, which raises the output limit on the Message Batches API to 300k tokens. It applies to these nine models:

- **Opus:** Claude Opus 5.5, Claude Opus 5, Claude Opus 4.8, Claude Opus 4.7, Claude Opus 4.6
- **Sonnet:** Claude Sonnet 5.5, Claude Sonnet 5, Claude Sonnet 4.6
- **Haiku:** Claude Haiku 5.5

Claude Opus 5.6, Claude Sonnet 5.6 and Claude Fable 5.2 are absent from that list, so the checkbox stays disabled for them. When it is ticked, the tool submits the job through the Message Batches API with the header, since the beta limit applies there rather than to synchronous Messages API calls.